After building her first tool server, a data analyst opens Claude for Desktop and finds no sign of any tool controls, so she wonders whether her installation lacks the feature. The interface elements for the Model Context Protocol (MCP) appear in Claude for Desktop only when at least one server is properly configured.

She opens `claude_desktop_config.json` and lists her server under the `mcpServers` key. For the Spring AI Java weather server on macOS or Linux, the entry looks like this:

```json
{
  "mcpServers": {
    "spring-ai-mcp-weather": {
      "command": "java",
      "args": [
        "-Dspring.ai.mcp.server.stdio=true",
        "-jar",
        "/ABSOLUTE/PATH/TO/PARENT/FOLDER/mcp-weather-stdio-server-0.0.1-SNAPSHOT.jar"
      ]
    }
  }
}
```

The path must be absolute. Saving the file is followed by one more step: restarting Claude for Desktop.